A developer at a museum has exhibit catalogues as PDFs and curator notes as plain text. He wants visitor answers that point to specific lines, and wonders whether he must cut all that material into pieces himself first.

He does not have to. When Anthropic's Citations feature is enabled, the API processes user-provided source documents, which can be PDF documents or plain text files, by chunking them into sentences. Chunking means splitting a document into smaller units. Those sentences are passed to the model along with any user-provided context and the user's query. There is also an alternative: users can provide their own chunks for the source documents. If the developer prefers his own divisions of the curator notes, he can supply them. Anthropic described both routes when it announced Citations on June 23, 2025.